Which Claude Fable 5 document to open depends on the question being asked. If the question concerns safety evaluations or deployment decisions, for Claude Fable 5 or for Claude Mythos 5, the answer is in the report on anthropic.com that covers both models, the system card. If the question is what prompt Claude Fable 5 works with on claude.ai and in the Claude apps, a different document applies: the system prompt, found in the Claude Platform release notes.